A developer of a hiking app wants users to ask what to bring on a trail, with Claude able to look up the forecast first. She is unsure what the opening call must contain.

In the Claude Messages API, the first request of a tool loop does two jobs: it defines the tool and asks the question. This example uses four top-level fields. `model` picks the model, `max_tokens` is set to 4096, `tools` lists the functions Claude can call, and `messages` holds the question as a `user` message.

```json
{
  "model": "claude-opus-5-6",
  "max_tokens": 4096,
  "tools": [
    {
      "name": "get_weather",
      "description": "Get the weather forecast for a city.",
      "input_schema": {
        "type": "object",
        "properties": { "city": { "type": "string" } },
        "required": ["city"]
      }
    }
  ],
  "messages": [{ "role": "user", "content": "What should I pack for Lands End today?" }]
}
```

If Claude calls `get_weather`, the hiking app builds a second request from the response.